**Headers for archiving a dream**

*What headers does the Claude API's Archive a Dream call take? I'm writing a raw HTTP client and want to know the types.*

Apart from authentication, `POST /v1/dreams/{dream_id}/archive` lists three headers, all marked optional:

- `anthropic-version`, a string
- `anthropic-beta`, an array of AnthropicBeta values
- `anthropic-workspace-id`, a string

Anthropic's example requests for this endpoint send the version and beta headers with these values:

```
anthropic-version: 2026-10-21
anthropic-beta: dreaming-2026-04-21
```

The Claude Platform on AWS example also sets `anthropic-workspace-id`. Because the Dreams API is in research preview, its request and response shapes are volatile and may change without the deprecation period that stable endpoints get.